Task success, in Claude Academy's AI fluency framework, is how often a complex task done with AI comes out right. It goes up as a person learns three practices: managing context, using skills for repeatable tasks, and automating the right things. More generally, task success rises as people use more tools and strategies, and it is how a leader sees someone's ability to complete complex tasks with AI.